People whose information the venture capital firm Airtree holds should know "there's always a human in the loop when it counts," according to Partner Jackie Vullinghs, who called this key to being deliberate and transparent about AI use when sensitive information is handled. In practice, nothing may inform a decision or be published until a person has verified and reviewed it. That internal requirement covers all content generated by Claude Cowork at Airtree.